"Our bills are under control," says the co-owner of a dog grooming salon, "but I can't tell whether we're winning new customers." Her question is about growth, and she would like the answer every week.

In Anthropic's Small Business plugin, that is the case for the marketing-monday skill. It is meant for an owner who asks how the business is growing rather than how it is paying its bills. Plain requests such as "how's marketing doing," "give me my Monday growth brief," or "set up a weekly marketing update" are among the phrasings that call for it, and it suits both one-off and recurring checks. The skill offers once to run on a weekly cadence. If she says yes, it sets the schedule up; the cadence is set only on an explicit yes.